**Walk-through: a BotDelegate object from construction to leaving the session**

This walk-through follows the `BotDelegate` class from the Zoom plugin's Linux Video SDK session-join example in anthropics/knowledge-work-plugins. The class overrides the event callbacks of the SDK interface `IZoomVideoSDKDelegate`.

*Construction.* The constructor, `BotDelegate() : running_(true) {}`, switches on a private `std::atomic<bool>` named `running_`. From then on `isRunning()` returns true until the flag is cleared.

*Joining.* The first of three session callbacks is `onSessionJoin()`, which in the example prints session details and starts audio. Failures are reported to `onError(ZoomVideoSDKErrors errorCode, int detailErrorCode)`, which prints both values.

*During the session.* Users arriving and departing are covered by `onUserJoin` and `onUserLeave`, each with an `IZoomVideoSDKUserHelper*`. A change in video status goes to `onUserVideoStatusChanged` with an `IZoomVideoSDKVideoHelper*`, and a change in audio status goes to `onUserAudioStatusChanged` with an `IZoomVideoSDKAudioHelper*`. The second parameter of all four is `IVideoSDKVector<IZoomVideoSDKUser*>* userList`.

Several other events get no response, because their overrides have empty bodies. For recording, these include `onCloudRecordingStatus(RecordingStatus, IZoomVideoSDKRecordingConsentHandler*)` and `onUserRecordingConsent`. For network and security, they include `onUserVideoNetworkStatusChanged`, `onSSLCertVerifiedFailNotification`, `onProxySettingNotification` and `onProxyDetectComplete()`.

*Leaving.* The third session callback clears the flag, as the implementation file `BotDelegate.cpp` shows:

```cpp
void BotDelegate::onSessionLeave() {
    printf("[EVENT] Session left\n");
    running_ = false;
}
```

Calling the public method `stop()` sets `running_` to false in the same way, after which `isRunning()` returns false.